Routing Claude Code through a gateway can produce the 400 error `Extra inputs are not permitted` in two ways. In one, the gateway sends an Anthropic-format body to an upstream whose schema differs, and that upstream refuses the beta-only fields. In the other, the gateway keeps the body but loses the header that switches those fields on, leaving the API with unrecognized inputs such as `context_management` or tool search's `defer_loading`. The second case is fixed in the gateway's configuration by forwarding that header, which is named `anthropic-beta`.